**Which organization's plugins or connectors come back when I use a Compliance Access Key, and how do I switch?**

Each Plugins API or Connectors API read covers exactly one organization, and the key's reach decides which:

- A key covering the parent organization defaults to the linked organization it was created in. Pass the `organization_id` query parameter to read another.
- A key with no organization of its own must always send `organization_id`.
- A key restricted to one organization reads only that one.

The parameter takes a linked organization's UUID or its `org_`-prefixed ID:

```text
GET /v1/organizations/connectors?organization_id=91012d09-e48b-438e-a489-1bebfd8fa6f9
```

The key needs `read:compliance_org_data`, with the Compliance API on. Connector calls also need `anthropic-beta: ce-connectors-2026-09-16`, because that API is a Claude Enterprise beta, unavailable with HIPAA readiness enabled.